**Skill (in Claude)**

A skill is a set of written instructions that Claude opens when a job matches it. Claude Academy's AI Fluency for Scientists (beta) course uses this definition when it teaches scientists to hand off part of their work. A skill might describe how to turn meeting notes into a list of actions, owners and due dates. When a job of that kind comes up, Claude opens the skill and has the instructions for it.